**Previewing the messages a prompt generates**

After writing a prompt for an MCP server, a developer can look at the messages it would send to Claude. The check takes three steps: opening a Prompts section, choosing the prompt from it, and filling in whatever parameters are required, such as a `doc_id` for a document formatting prompt. The generated messages appear as the result. The tool offering this Prompts section is the MCP Inspector.